A nonconformance report should quote the number the gage actually wrote, such as "hole diameter 0.512 in," and a normalized value is not that number. For this reason measurements are drawn from the quality system's CSV or XLSX export and not the consolidated workbook. The consolidated dataset remains the place for identity questions, namely the work order, the lot and the parts' whereabouts. That division of inputs is set by `ncr-writeup`, a skill in Anthropic's Claude for Manufacturing plugin.